**How much context MCP servers take up in Claude Code**

Until Claude actually uses a particular MCP tool, Claude Code puts just the tool names and the server instructions into context. This happens because tool definitions are deferred by default. Those names and instructions still occupy space, so turning off servers that are not in active use reduces overhead further. To list the configured servers and disable the idle ones, run `/mcp`.